Tightening a spend cap partway through a Claude Managed Agents session is allowed. If a session capped at $30.00 has consumed exactly $12.00 at list prices, the cap can drop to $15.00 (`"1500"` cents) or rise to $50.00 (`"5000"` cents). Setting it to $12.00 or $10.00 does not work, since the new figure has to be strictly above what is already consumed. Such an update returns the 400 `budget.max_list_cost must be greater than the session's consumed list cost`.